Four tools let Claude get information about Braze canvases: a list, details, a data series, and a data summary. They are named `get_canvas_list`, `get_canvas_details`, `get_canvas_data_series`, and `get_canvas_data_summary`. Braze marketers find them in the Braze connector, a Claude marketplace listing meant for answering questions, analyzing trends, and providing insights.